A front-end developer is restyling the cards of a carrier demo and wants the server and each web app in its own terminal, so she can restart one without stopping the others. The telecom example (ACME Mobile) in Anthropic's anthropics/commerce-agents repository can be started piece by piece.

First she runs `npm ci` in `examples/`, which installs the npm workspace holding the shared `web-shared` package and the web apps. Then she starts each process:

```bash
uvicorn telecom.api.main:app --app-dir examples --reload --port 8002
(cd examples/telecom/storefront-web && npm run dev)     # :3002
(cd examples/telecom/merchant-web && npm run dev)       # :3102
```

The `uvicorn` command serves the API on port 8002. Running `npm run dev` in `examples/telecom/storefront-web` serves the storefront on port 3002, and the same command in `examples/telecom/merchant-web` serves the merchant portal on port 3102.